# The one Zoom poll endpoint without a `:master` scope

Of the seven endpoints in the Polls table of the Zoom plugin's `granular-scopes.md`, six have a granular OAuth scope ending in `:master` and one does not. The Zoom plugin is a partner-built Claude plugin for Zoom integrations in the anthropics/knowledge-work-plugins repository. The exception is the endpoint for reading results after a meeting, named "List past meeting's poll results". Its two listed scopes are these:

```
meeting:read:list_poll_results:admin
meeting:read:list_poll_results
```